Priya administers her company's Claude Enterprise organization. She built a custom role for application security engineers, set its capabilities to "All generally available", and assigned it to four people. None of them can open the tool that scans repositories for vulnerabilities.

That tool is Claude Security, which watches codebases for vulnerabilities and suggests patches for human review. It is in beta for Enterprise plans, and while it remains in beta, the "All generally available" capability setting does not include it. Priya's role therefore never granted access.

A member on a custom role needs two capabilities to use it: **Claude Security** and **Claude Code**. One of them alone is not enough. Priya should edit the custom role so that it explicitly includes the **Claude Security** capability, and confirm that **Claude Code** is granted as well.